**AI Fluency for small businesses: an overview of the Claude Academy course**

"AI Fluency for small businesses" is a Claude Academy course for owners and staff of small companies who want practical skills in collaborating with AI. It applies a method called the 4D Framework to everyday business tasks such as research, customer data, and operations, and it asks learners to do this work while staying true to the mission and values of their business.

The 4D Framework is named for its four interconnected competencies: Delegation, Description, Discernment, and Diligence. The course defines each one and explains how it applies to small business work.

Seven lessons are arranged in five parts:

1. **Introduction and AI Fluency framework** (2 lessons). Learners define AI Fluency and meet the four competencies. They also articulate their values, goals, and constraints so that later AI interactions begin from the right context.
2. **How AI works** (1 lesson). This part builds a working mental model of what today's AI can and cannot do reliably.
3. **The Description-Discernment loop** (1 lesson).
4. **The Delegation-Diligence loop** (1 lesson).
5. **Putting it all together** (2 lessons). All four dimensions of the framework are combined here.

The third and fourth parts each pair two of the competencies, so all four Ds appear in a loop before the final part unites them. The whole course runs about 3.5 hours and contains 1 quiz. Learners earn a completion badge at the end.